**Q: I take payments through Paytm for my shop. Is there something that hooks my merchant account up to Claude?**

Yes. It is called Paytm Payment Gateway, and it is listed on the Claude marketplace at claude.com/marketplace/plugins/paytm-for-business. The page address uses the name paytm-for-business, while the listing's title is Paytm Payment Gateway. It connects a Paytm merchant account to Claude, which gives Claude access to that merchant's payment operations. The listing's tagline is "Make Claude your Paytm Payments assistant," and the page carries an "Add to Claude" link.